A business reporter is writing about why some startups stick with their AI supplier even when customers complain about part of the product. She needs a founder's reasoning in his own words.

Anthropic's case study of Rocket (Rocket.new) contains one. Rocket generates websites from a single prompt and had built on Claude Sonnet 4 from the beginning. Users praised the depth of its sites but found the designs outdated, and the team considered moving design generation to another model. Vishal Virani, Rocket's CEO and co-founder, explained why it stayed with Claude: "The code quality is up to the mark, very low hallucination—we didn't want to compromise on our solutioning depth by switching to another model."

The assessment is Virani's, and it rested on what his team had already seen in Claude's output. Rocket went on to pursue better visual results from Claude Sonnet 4.5.